**`JwtBearerEvents.OnForbidden` in a C# MCP server**

`OnForbidden` is the ASP.NET Core event a C# Model Context Protocol (MCP) server uses to write the `403` challenge for a valid token that lacks a required scope. The MCP C# SDK sends no such challenge itself. The handler sets a `WWW-Authenticate` header with `error="insufficient_scope"`, the needed scope, and `resourceMetadataUrl`, the address of the server's Protected Resource Metadata (PRM) document.

```csharp
options.Events = new JwtBearerEvents
{
    OnForbidden = context =>
    {
        context.Response.Headers.WWWAuthenticate =
            $"Bearer error=\"insufficient_scope\", scope=\"mcp:tools\", resource_metadata=\"{resourceMetadataUrl}\"";
        return Task.CompletedTask;
    },
};
```